**The `resources` of a session on a self-hosted environment**

`resources` on a Claude Managed Agents (beta) session are limited to one type when the environment is self-hosted: `memory_store`. Add a `file` or a `github_repository` and the API answers with a 400 error. Scheduled deployments aimed at a self-hosted environment are held to this rule as well. A session that needs input files of its own receives them by having the files staged for that session, not through a `file` resource.